**Amazon Bedrock requirements for the Cyber Verification Program?**

Your organization needs a data retention exemption, and that exemption must cover the program. A data retention exemption is Anthropic's authorization to use Claude Fable or Claude Mythos models under Legacy ZDR.

Enterprise Frontier Safeguards (EFS, in beta) on Amazon Bedrock isn't a substitute, because it doesn't make the Cyber Verification Program available by itself. Don't confuse Bedrock with Claude Platform on AWS, where the program does work with EFS. If you lack a covering exemption, your Anthropic account team can discuss options, or the Anthropic sales team if you have no account team.